The plan-payroll skill in Anthropic's Small Business plugin handles "can I make payroll" and "run payroll" as a single worry and puts both into one chain. Its stated reasoning is that owners are not asking two separate questions. According to the skill, splitting them across two sessions "is how a run gets keyed in at 11pm without anyone checking the bank balance first." The chain therefore checks coverage, closes any gap and prepares the run together.